`Tool*` and `BetaTool*` are two class name patterns for tool definitions in the Anthropic Java SDK for the Claude API. Classes matching `Tool*`, such as `ToolBash20250124` and `ToolTextEditor20250728`, are non-beta and reside in `com.anthropic.models.messages`. Those matching `BetaTool*` are beta-endpoint types, found in `com.anthropic.models.beta.messages`.

```java
import com.anthropic.models.messages.ToolBash20250124;
import com.anthropic.models.messages.ToolTextEditor20250728;
```

The imports above go with the non-beta `client.messages()` path.